**Our GitHub ruleset blocks direct pushes to `main`. How is the `ant apply` workflow supposed to push its lockfile?**

Let it push as a GitHub App that is allowed to bypass the rules. After `ant apply` changes Claude API resources, the workflow must commit `claude-lock.json`, the lockfile of resource IDs, to the default branch, and a rule against direct pushes stops that.

The fix has two parts:

1. Add a GitHub App to the bypass list of your ruleset.
2. In the workflow's `actions/checkout` step, set `token` to that app's installation token.

Left unfixed, the lockfile never lands, and the following run either creates the new resources a second time or, if the earlier run also updated a resource, refuses to apply.